Schema version, vendor and product are not read from an Anthropic Compliance API Security posture activity; your pipeline adds them when it builds the Open Cybersecurity Schema Framework (OCSF) event. The string `1.6.0` goes in `metadata.version`, `Anthropic` in `metadata.product.vendor_name` and `Compliance API` in `metadata.product.name`, identically on each event. One more value needs arithmetic: multiply the `class_uid` by 100 and add the `activity_id`. For class `3004` and activity `11` the result is `300411`, which is stored as `type_uid`.